**A daily report for a plant with no floor plan saved**

A plant that has never saved a floor plan still gets its daily production report, unchanged apart from the missing floor view. In place of that view the reader sees a single line, "No floor layout is on file. Attach a floor plan (PDF or image) to set one up." This is how step 9a of `daily-production-report` behaves when the whole floor layout section is absent from the plant profile, a rule set by the floor layout contract of the claude-for-manufacturing plugin.